"Won't it just pick one?" asks a developer deploying a Python chess-commentary bot on a host where no AWS region is configured anywhere. The bot calls Claude through Claude Platform on AWS with the beta `AnthropicAWS` client.

The client does not pick one, because it has no default region. It uses a region for two things: signing requests with AWS SigV4 and building the base URL. When it needs a region and finds none, it fails with an error. The direct fix is to pass `aws_region` when creating the client or to set the variable:

```bash
export AWS_REGION='us-west-2'
```

One setup needs no region at all: the client authenticates with an API key, and the base URL comes from the `ANTHROPIC_AWS_BASE_URL` environment variable. Both conditions have to hold.